A person preparing for a run, a study session or a party can ask for music in a Claude conversation and receive fitting songs, artists or playlists right there. Requests may name songs, artists, albums or playlists, and playback happens in Spotify. This ability comes from the Spotify plugin offered in the Claude marketplace on claude.com.